A developer porting a tool-scripting workload from Microsoft Foundry (hosted on Anthropic) to Claude Platform on AWS may find that the model in use is no longer listed. The workload relies on programmatic tool calling, in which Claude calls tools from code through the Messages API. Three models are supported for it on Microsoft Foundry, on Claude Models on Google Cloud (Anthropic managed), and on the Claude API, yet are unlisted on Claude Platform on AWS. They are Claude Mythos 5, Mythos 5.1, and Mythos 5.2.